**inventory-planner: cleaning the sales baseline**

inventory-planner, a skill in Anthropic's Small Business plugin, tells Claude to exclude one-off distortions from an item's sales baseline wherever they can be identified. Its examples are a single wholesale order, a returned batch, and a stockout period during which the item could not sell. The skill stresses the last case: "A period of zero sales because there was no stock is not zero demand." Treating it as zero demand, the skill warns, is how an item gets under-ordered forever.